"Are the tools from this MCP server on by default, and under what permission rule?" A site reliability engineer gets this question about a Claude Managed Agents agent that her on-call rotation relies on, and she wants the answer from Terraform.

She reads the agent with the `anthropic_beta_agent` data source from Anthropic's Terraform provider (`anthropics/anthropic`, public beta) and looks at `tools.mcp_toolset.default_config`. The schema defines it as the "Resolved default configuration for all tools from an MCP server." It has two read-only attributes. `enabled` is a Boolean and answers the first half of the question. `permission_policy`, the permission policy for tool execution, answers the second half through its nested `always_allow`, `always_ask` and `auto` attributes. The neighboring `mcp_server_name` String tells her which server the default belongs to.